A consultant inherits a client's Claude Code setup and has three questions on his first morning. Which agents are already defined? Can he adjust the startup wait for a language server? Can he switch off the largest context size?

Claude Code 2.1.50 has an answer for each. This CLI command lists all configured agents:

```bash
claude agents
```

For LSP (language) servers, the release added support for `startupTimeout` configuration. To disable 1M context window support, it added the `CLAUDE_CODE_DISABLE_1M_CONTEXT` environment variable.

One related change in version 2.1.50 went the other way for people who want the large window. Opus 4.6 in fast mode gained the full 1M context window in that release, so the consultant should know about it before deciding whether to disable 1M support.